A self-referencing `input_schema` works on the Claude API as long as Claude calls the custom tool directly. The request starts failing once that tool is opened to programmatic tool calling, in which Claude's script makes the call, by adding a code execution version like `code_execution_20260120` to `allowed_callers`. Any reference cycle built with `$ref` rules the tool out for calls from code. The failure is an `invalid_request_error` with status 400, and its message contains `Circular $ref detected`.